The Enterprise Frontier Safeguards (EFS) CloudFormation template is Anthropic's Amazon S3 setup for customer-managed storage. Deployed in the customer's AWS account, it creates a single S3 bucket that holds retained data, transcripts and review files, the KMS key that encrypts that bucket, and seven IAM roles for Anthropic to assume. All seven roles appear in every stack, whether or not each is in use. As a result, deciding later to keep a different kind of data in the bucket does not require updating the stack.